**"Start with test specifications"**

"Start with test specifications" is the first recommendation for test-driven development with Claude Code in Anthropic's guide on scaling agentic coding. Instead of asking Claude Code to "build a user authentication system," the developer begins by having it write comprehensive tests. Those test cases should define exactly what success looks like, and for this example the guide lists four areas: authentication flows, edge cases, error handling and security requirements.